**I keep seeing Speko described as a "voice AI platform." What does that actually cover, and how many models are behind it?**

According to its Claude marketplace listing, Speko is a platform for voice agents, meaning agents that both make and take phone calls. The listing says Speko offers one API across three kinds of speech models: 73 text-to-speech models, 54 speech-to-text models and 20 speech-to-speech models. Text-to-speech turns written text into audio, speech-to-text turns audio into written text, and speech-to-speech works from spoken input to spoken output. Those counts are the figures given in Speko's listing.